Brex, the financial platform for corporate cards, spend management, banking and travel, holds a belief about where value in its market is heading. As AI advances, Brex expects the differentiating value in spend management to shift away from software features and toward three things: compliance expertise, partnerships and intelligent automation. Anthropic's case study on Brex says that the company's collaboration with Anthropic and Amazon Web Services (AWS) aligns with this belief.